**What to put in Claude for Word's Instructions**

Instructions, a field under Settings in the sidebar of the Claude for Word add-in (Pro, Max, Team, and Enterprise plans), stores preferences that apply to every conversation in Word. It suits three kinds of content: tone and style conventions such as "use formal tone" or "follow APA citation style", document structure preferences, and recurring context about the user's workflow. These entries apply only to Word, not to Excel or PowerPoint.